# Worked example: rating a PDF summarizer built on the Claude API

A developer builds a service that summarizes PDF reports with the Claude Messages API and wants to know how each part is rated for zero data retention (ZDR) and HIPAA readiness. ZDR here means both Legacy ZDR and the beta EFS ZDR, which is rated for `api.anthropic.com` only.

**First design.** The service counts tokens at `/v1/messages/count_tokens`, sends each PDF inline to `/v1/messages`, uses prompt caching for shared instructions, enables citations and sets `effort`.

Every part is rated "Yes" for both arrangements. Token counting, citations and effort are fully eligible, and so is PDF support when the document travels inline. Prompt caching doesn't store prompts or outputs; its KV cache representations and cryptographic hashes stay in memory for the cache's time to live and are deleted promptly after expiry.

The rating would hold if the developer added fast mode (`speed: "fast"`, since ZDR applies regardless of speed), data residency (`inference_geo`), search results (the `search_results` source) or mid-conversation system messages (`role: "system"`, with nothing stored server-side after the response).

**Variation: upload the PDFs first.** Using `/v1/files` brings in the Files API, rated "No" for both. Files persist until someone deletes them or their configured expiration arrives. The HIPAA eligibility of PDF support doesn't extend to PDFs sent this way.

**Variation: run the job as a batch.** Submitting to `/v1/messages/batches` is also "No" for both, because asynchronous processing requires storage with 29-day retention. For some organizations under EFS ZDR, or with Anthropic Human Review off, the Batch API refuses new batches.